**Q: I assumed every MCP resource comes back as plain text I can use as is. Now one of mine is clearly JSON. How is my client supposed to tell the difference?**

That assumption doesn't hold, because resources in the Model Context Protocol (MCP), the data a server exposes for prompts, can return different types of content. Your MCP client needs to parse each one appropriately.

The MIME type is your hint. It arrives as metadata with the resource data, and a Python client reads it from `resource.mimeType`, where `resource` is the first element of the response's `contents` list. Check that value to choose a parsing strategy. If it is `application/json`, parse the text as JSON. If the resource is plain text, return it as a string.